Claude Models on Google Cloud exists as an Anthropic managed platform and a Google managed platform, and their Messages API fast mode lists differ by one model. Fast mode is Claude's option for faster output at premium pricing. Anthropic managed has it available for Claude Fable 5.2, Claude Mythos 5.2, Claude Opus 5.6 and Claude Opus 5.5, and no other platform covers all four. Google managed has the first three and lacks Claude Opus 5.5.